A nonprofit's outreach director runs monthly online talks and wants comparable numbers showing how involved each audience was. The webinar engagement example in the Zoom plugin's usage-reporting guide, from Anthropic's knowledge-work-plugins repository, starts with four counts taken from Zoom's webinar reports:

```javascript
const registeredCount = participants.length + absentees.length;
const attendedCount = participants.length;
const participatedInQA = new Set(qa.map(q => q.email)).size;
const participatedInPolls = new Set(polls.flatMap(p => p.email)).size;
```

Registrations are participants plus absentees. The attendance rate is attendees divided by registrations. Q&A participation and poll participation each divide the number of unique emails by attendees, not by registrations. All three rates are multiplied by 100 and passed through `toFixed(1)`, giving percentages with one decimal place. The `calculateEngagementScore` function also returns `totalQuestions`, which is `qa.length`, and `averageAttendanceDuration`, the average of each participant's `duration`.